The vendor-agreement-review skill in Anthropic's claude-for-legal repository covers non-solicit and non-compete clauses in its jurisdiction delta check, which compares a contract's governing law with known divergences in enforceability. It lists these clauses as unenforceable in California, citing Bus. & Prof. Code §16600, as restricted in many EU jurisdictions, and as enforceable with limitations elsewhere. The item carries the tag `[jurisdiction — verify]`, marking it as a point to be checked.